A file can leave the session where it was written and be read by people who never saw the conversation, so its framing has to travel with it. An estate brief therefore states in its own text that it supports the advisor's review, raises items for the household's estate attorney, and is neither legal advice nor a legal review of the plan. Its contents are also limited to what the review needs, since estate, beneficiary and meeting-note data is confidential. Both requirements come from the estate-and-tax-brief skill in Anthropic's Claude for Financial Advisors plugin.